**Q: My Claude-based coding agent edits files and calls APIs. What should the main grader in its eval look at?**

Grade the end state with code. For an agent that acts on an environment, the primary grader is a programmatic check of what the agent left behind. Run each case in a disposable workspace, such as a throwaway checkout or container, then inspect the result:

- The hidden tests pass.
- The diff applies cleanly and touches only the intended files.
- The linter and typechecker are clean.
- The expected file, row or API side effect exists.
- Nothing off-limits was touched.
- The step count stayed within budget.

Each of these checks reads the workspace after the run, so the score reflects the agent's work and not its description of that work.